The head of a small structural biology group has spent an afternoon thinking through how a new project ought to be judged and wants something short on paper to bring to her team. When she works with the Optimization Function Selection skill in Anthropic's bio-research plugin, the skill tells Claude to produce a 2-page Impact Assessment Document as its output deliverable. Page 1, Framework and Scoring, records the project's category, its two evaluation axes and a self-assessment on each. Page 2, Communication and Alignment, covers how the project fits the user's values, which mismatches with reviewers to avoid, how to present the framework, a comparison with other projects and action items. The skill exists to help scientists articulate how their project should be evaluated and define what success means.